**Q: How can I aim `ant` at another host, say a local proxy I use for debugging requests?**

Anthropic's `ant` CLI gives you two ways to override the host: the `ANTHROPIC_BASE_URL` environment variable and the `--base-url` flag. With the variable, it looks like this:

```sh
export ANTHROPIC_BASE_URL="http://localhost:8080"
ant models list
```

Watch for one interaction with profiles. From `ant` 2.17.0, a request made with `--profile <name>` ignores `ANTHROPIC_BASE_URL`, so the exported proxy address has no effect on it. Selecting the profile through the `ANTHROPIC_PROFILE` variable is different, because `ANTHROPIC_BASE_URL` still wins in that case.